**Choosing the ID of a forked session**

A user who forks a Claude Code session and wants to pick the new session's ID combines three flags on the command line. One is `--fork-session`, another is either `--resume` or `--continue`, and the third, which carries the custom ID, is `--session-id`. Anthropic's changelog records support for custom session IDs in this combination as an addition in Claude Code 2.0.73.